ChartMogul's MCP server is built for founders and for go-to-market, product and finance teams. Its Claude marketplace listing gives five uses: investigating business performance, identifying growth opportunities, uncovering churn drivers, exploring customer relationships, and answering complex questions about a SaaS business. The listing says the server turns ChartMogul data into "actionable insights and faster decisions."